**Q: We've got negotiated rates and want spend limits on the Claude apps gateway. Which parts of the config deal with money?**

Three optional sections of the Claude apps gateway's `gateway.yaml` handle spend:

- `admin` configures Admin API authentication and the retention for spend limits.
- `enforcement` chooses whether spend limits behave fail-open or fail-closed.
- `pricing` holds contracted rates and a multiplier, which apply to the spend meter and to the cost figures that developers see.

Your negotiated rates therefore belong in `pricing`, and they affect the numbers shown to developers as well as the meter. All three sections are optional, and any that you omit takes its defaults.